**Q: Does Thomson Reuters have a checklist a model must pass before it's trusted?**

CTO Joel Hron's team settled on four requirements, described in Anthropic's July 8, 2026 article.

1. As part of the CoCounsel Legal system, Thomson Reuters' legal AI platform, the model must check its own citations before presenting findings to a human for final review and verification.
2. It must hold steady across long chains of tool calls, which demands better context management and dependable tool use over an extended run.
3. It must bring a human into developing the work product rather than one-shotting an answer.
4. It must free up time for work the Thomson Reuters team did not have the bandwidth to tackle before.